**Questions and answers: which Claude Code release changed it?**

These answers cover versions 2.1.139 to 2.1.142 of Claude Code, Anthropic's agentic coding tool.

**When did fast mode move to Opus 4.7?** In 2.1.142, which replaced Opus 4.6 as the default. Setting `CLAUDE_CODE_OPUS_4_6_FAST_MODE_OVERRIDE=1` pinned fast mode to Opus 4.6.

**Does a plugin need a `skills/` folder to offer a skill?** Not since 2.1.142. A plugin with a root-level `SKILL.md` and no `skills/` subdirectory is surfaced as a skill.

**Why is a plugin's `commands/` folder ignored?** Its `plugin.json` sets the matching key. From 2.1.140, `/doctor`, `claude plugin list` and `/plugin` warn about a default component folder ignored for this reason.

**Must `subagent_type` match exactly?** No. Since 2.1.140 the Agent tool disregards case and separators, and `"Code Reviewer"` finds `code-reviewer`.

**What happens with a prompt-type hook on `Setup`?** As of 2.1.142, prompt- or agent-type hooks on `SessionStart`, `Setup` or `SubagentStart` trigger a "use a command-type hook instead" error.

**What is `ANTHROPIC_WORKSPACE_ID` for?** Added in 2.1.141 for workload identity federation, it limits the minted token to one workspace when the federation rule covers several.

**Which release fixed Bedrock cross-account auth?** Version 2.1.141, in which a configured `awsCredentialExport` always runs, even when ambient AWS credentials resolve.

**Who gets reconnect retry for remote MCP servers?** All users, for transient failures, since 2.1.139.

**Can a closed session tab be reopened in VS Code?** Yes. Since 2.1.139, Cmd/Ctrl+Shift+T restores the most recently closed one, configurable via `claudeCode.enableReopenClosedSessionShortcut`.